**Comparison: thinking effort and context management in Claude computer use agents**

Two things a developer controls affect what a computer use agent costs and how fast it runs. Anthropic's May 2026 best-practices article, which applies to the Claude 4.6 family (Opus 4.6, Sonnet 4.6, Haiku 4.5) and Claude Opus 4.7, covers both.

**Thinking effort** sets how much the model reasons per action, and extra reasoning does not always help. Anthropic's reason is that coding and math problems are fundamentally different from UI automation, where finding the correct element and clicking the correct spot is perceptual, mechanical work and seldom deeply logical. Thinking contributes most when the model has to plan several steps in advance (Anthropic's example is "I need to open Settings, navigate to Privacy, then disable tracking"), recover after an unanticipated dialog or other unexpected UI state, check on-screen information against the task instructions, or finish challenging projects on professional software.

**Context management** governs what accumulates across actions. A single screenshot uses roughly 1,000–1,800 tokens, depending on resolution. Once the system prompt, tool definitions and text are included, well under 100 screenshots can fill a 200k context window. The aims are to bound the total token count and to keep prompt caching effective. Anthropic describes three layers that work together: cache breakpoint placement, screenshot pruning that leaves the cache intact, and history summarization for when pruning falls short.

On relative weight, Anthropic reports that effective context management influences long-running-agent cost and latency more than almost any other optimization.